**Q: An agent file in my repo's `.claude/agents/` declares an MCP server inline. I assumed that without trust it would still connect using static headers, like `.mcp.json` servers do. Why is it missing entirely?**

Inline servers in agent files are handled more strictly. Claude Code checks where the agent file came from: your project, for a file in its `.claude/agents/` directory, or an `--add-dir` directory. Until you trust that project or directory itself, Claude Code doesn't load the server at all. Its `headersHelper`, the shell command that generates request headers, never runs either.

The fallback you expected belongs to project `.mcp.json` and local-scope servers, which connect with static `headers` while untrusted. For the agent's server, trust the project or the `--add-dir` directory directly, since a parent folder's trust doesn't count.